**Q: I'm writing my first action template for the Claude Agent SDK email-agent demo. I assumed that exporting one function was enough. What does the file need?**

A function alone is half of it. Each TypeScript action template file exports two things. The first is `config`, typed `ActionTemplate`, which holds the template's metadata and parameter schema. The second is `handler`, an async function that receives the parameters and an `ActionContext`, executes the one-click action, and resolves to an `ActionResult`. All three types are imported from `../types`.

```typescript
import type { ActionTemplate, ActionContext, ActionResult } from "../types";

export const config: ActionTemplate = {
  id: "example_action",
  name: "Example Action Template",
  description: "What this template does",
  parameterSchema: {
    type: "object",
    properties: {
      recipient: { type: "string", description: "Email recipient" }
    },
    required: ["recipient"]
  }
};

export async function handler(
  params: Record<string, any>,
  context: ActionContext
): Promise<ActionResult> {
  return { success: true, message: "Action completed successfully" };
}
```